A Claude Code hook command that locates its script through a path placeholder needs some care in how it is written. If the hook is written in shell form, every placeholder goes inside double quotes, as in `"${CLAUDE_PROJECT_DIR}"/scripts/security-check.sh`. The same holds for `${CLAUDE_PLUGIN_ROOT}` and `${CLAUDE_PLUGIN_DATA}`. Given the choice, though, the form to prefer for hooks that reference any of these placeholders is exec form.